**I assumed that a JWT from Claude's auto-connect feature can be reused until it expires. Is that right?**

It isn't. Under Enterprise Managed Auth, which Claude calls auto-connect and offers on Team and Enterprise plans, the JWT is an identity assertion that your connector's authorization server exchanges for an access token. Your server must refuse an assertion presented a second time, so a valid signature and an unexpired `exp` aren't sufficient.

Check the audience as well. The `aud` claim has to be your authorization server's own issuer, and an assertion with any other `aud` must be refused. Before launch, test both: submit one assertion twice and confirm that the second attempt fails, then submit an assertion with a different `aud` and confirm that it fails too.